After one user's token is exposed, a developer whose app offers signing in with Claude (beta) can end the app's access for that user alone, but should expect a short tail. An access token may keep working for a few minutes, and an ID token remains valid for the rest of its 10-minute life. Only the refresh token fails immediately. The action that starts this cutoff is unlinking the user's sign-in connection, the record of the lasting link, and it is irreversible.